**Q: I figured the way to improve results from Claude is to just start tweaking my prompt until it feels better. Do I need anything set up first?**

Three things should already exist before you begin prompt engineering with Claude, according to a reference answer in the evaluation set of the Claude Cookbook guide "Retrieval augmented generation" (July 2, 2024):

1. Clear success criteria.
2. Ways to empirically test against those criteria.
3. A first draft prompt to improve.

For a customer support bot, that would mean defining what a good reply is, having a test that checks replies against that definition, and writing an initial prompt. The tweaking starts after that, with test results to measure against instead of a feeling.